A machine learning engineer, Hana, leaves long background commands running through Claude Code on an SSH server. Her admin has just enabled `codeSessionRetentionIncludeSshAndWsl` in Claude Desktop on 3P (since version 18.19841.0), which deletes SSH and WSL Code sessions idle for the `codeSessionRetentionDays` period plus 7 days. She wants to know whether her jobs are safe.

On a connected host, the app first ends Claude Code that is idle as far as it can tell, and any work the app cannot see ends with it. Work the app knows about, such as background commands or queued messages, postpones the deletion, as does being unable to end Claude Code. The delay usually runs to the period plus 37 days. After that the work is stopped or lost, though Claude Code may still be running on the host.